Anthropic's guide "Building Effective AI Agents" separates agents from traditional automation by how much is fixed beforehand. Traditional automation, it explains, requires rigid prewritten scripts with every step mapped in advance. Agents instead assess a task, choose appropriate tools, try approaches, evaluate results and adjust strategies as needed. The guide likens this to the way a skilled employee tackles unfamiliar projects.